Chidi leads a mobile app team and keeps messaging his company's Owner with small requests about Claude in the team's Slack channel: a different model, one more repository, a new credential, updated instructions. On the Enterprise plan, the Owner can name him a channel manager in Claude Tag (Claude in Slack), a member who sets up a specific channel without the Owner role.

For that channel, Chidi can set the default model, add repositories, manage credentials and plugins in the channel's bundle (its package of access), and edit channel instructions. He can add only repositories that his own GitHub account is an admin of, and he can't edit a bundle that an Owner created or that other channels share.

Every other setting at `claude.ai/admin-settings/claude-tag` stays with Owners. On the Enterprise plan, an Owner can delegate most of them through the **Claude Tag Admin** permission.